Rehearsing alone in his kitchen, a meetup organizer runs Agent Battle without any live event and hits two errors in a row. This Claude Managed Agents Minecraft workshop, in anthropics/cwc-workshops, runs in SOLO mode when `.env.event` has an empty `EVENT_URL`, using a local event server and one quick-tunnel.

His first error, `event server failed`, is logged in `/tmp/event-local.log`. The `/cwc-setup` playbook says the usual cause is a missing install in the `event` directory:

```bash
(cd event && npm install)
```

His second, `tunnel failed`, occurs only in SOLO mode. The playbook calls it a transient issue with cloudflared, and the fix is to re-run `./setup.sh`. If `/tmp/cloudflared` is missing or zero-byte, the instruction is to delete it so that `tunnel.sh` downloads it again.